GetMemoryStore returns the details of one memory store in Claude Managed Agents (beta), and UpdateMemoryStore changes that store. A memory store is persistent memory scoped to the workspace. The two operations share a path and differ by HTTP method:

```
GET  /v1/memory_stores/{memory_store_id}   # GetMemoryStore
POST /v1/memory_stores/{memory_store_id}   # UpdateMemoryStore
```

Like other memory store endpoints, they use the `agent-memory-2026-07-22` beta header, which the SDK sets.